The Articulate plugin for Claude has two key use cases according to its marketplace listing: "Create a training outline" and "List trainings." It therefore handles both new and existing material. Besides producing an outline for training that has not yet been built, it lets users search and browse the courses they already have.